Whether a legal-builder-hub user begins, resumes or skips setup depends on the condition of the plugin's config CLAUDE.md. An already populated file, with neither placeholders nor a pause comment, counts as configured, so setup is skipped unless the user passes `--redo`. Leftover `[PLACEHOLDER]` markers without a pause comment show an unfinished template, and the user is offered a fresh start or a resume from those markers. A `<!-- SETUP PAUSED AT: -->` comment brings a greeting and an offer to continue from there, and a missing file starts the interview. This logic is the cold-start check in the `cold-start-interview` skill of anthropics/claude-for-legal.